The termination-review skill in Anthropic's employment-legal plugin gives Claude two formatting instructions for its output. First, Claude is to prepend the work-product header found under `## Outputs` in `~/.claude/plugins/config/claude-for-legal/employment-legal/CLAUDE.md`. That header differs by user role, as described under `## Who's using this`, and it always comes first. Second, Claude is to match the memo format of the seed termination memos referenced in that configuration, where such a format exists.